**Q: Plugin version history via the Claude API: which endpoints? I also want just the latest.**

The beta Organization endpoints offer two GET calls for a Plugin's versions:

```
GET /v1/organizations/plugins/{plugin_id}/versions
GET /v1/organizations/plugins/{plugin_id}/versions/{version}
```

List Plugin Versions, the first, gives the history, ordered newest first. Get Plugin Version, the second, retrieves a single version, either a specific one by its ID or the Plugin's newest version. Keep in mind that newest and served can differ: if an organization-owned Plugin's served version has been pinned through Update Plugin, later uploads through the API are stored without changing what members are served.